A developer of a legal-research prototype keeps two terminal tabs open. In one he experiments with prompts through `ant`, the Claude API's command-line tool. In the other he has just signed in for organization administration, assuming that the effect stays inside that tab:

```bash
ant auth login --profile admin --admin
```

Part of it doesn't. Naming `admin` in the sign-in makes it the active profile, the stored sign-in used by any command that names none, and his other shells share that setting. Until he switches back, clients in the experiment tab that rely on the active profile, `ant` among them, can run as an admin, with the ability to make changes across the organization.

He should run `ant profile list` before the sign-in to note the starred profile, then restore it when finished. If it was `default`:

```bash
ant profile activate default
```